**The session starts but the bare domain returns nothing**

A Claude Managed Agents (beta) session in a `limited` environment can be created successfully and still get no content from `example.com` through a web tool whose `allowed_domains` names that domain. The creation check treats the bare domain as covered by a wildcard, although the wildcard really matches subdomains only. The cause is an environment whose `allowed_hosts` holds just `*.example.com`. When the agent needs the site as well as its subdomains, the list should carry both entries:

```python
"allowed_hosts": ["example.com", "*.example.com"]
```